**Choosing a target for a brand-new project**

Starting from an empty repository, Aiko is building both halves of an architectural-rendering tool on the Model Context Protocol (MCP). Renders take a long time, so she wants the server to reply with a handle that the client can poll. She has no older peers to support.

The Tasks extension fits. SEP-2663 (created 2026-04-27, Final) calls one pairing the canonical case: protocol version `2026-06-30`, with the client declaring `io.modelcontextprotocol/tasks`. The extension's full task lifecycle applies there. The client includes the extension in its per-request capabilities, and the server decides for each `tools/call` whether to create a task, marked by `resultType: "task"`. The client then uses `tasks/get` to poll, `tasks/update` to submit input, and `tasks/cancel` to signal cancellation. Because SEP-2663 is a historical record, Aiko should check the current MCP specification for changes made after finalization.